Claude Cowork now includes its own built-in browser, which needs no installation and is fully separate from the user's own browsing. For people new to browser use, Claude uses this built-in browser by default. People who already use the Claude in Chrome extension keep it as their default, and Claude goes on working in their browser, where they are already signed in. The default can be switched anytime in Settings → Cowork → Preferred browser.